**I figured subagents were a rounding error on the bill next to the lead model. True when Claude Fable 5.2 is orchestrating?**

That assumption can be expensive. Subagents can account for a large part of a session's cost, so find out which model yours run on by default.

The architecture itself has support: early testers had good results using Claude Fable 5.2 as the planner and orchestrator for other models, and delegation can speed up work that runs well in parallel. How much Claude Fable 5.2 actually hands off depends on your harness and tasks, so look at the subagents' share of token use in your own sessions.